An outbound quote package may not have controlled technical data gathered into it unless an explicit gate is in place. The requirement applies to data under ITAR or EAR, to export-controlled data, and to technical data restricted in any other way. It blocks the work and is not a mere caution to the user. Claude for Manufacturing's `supplier-quote-request` skill lists this condition, restricted data, as the second of its two hard stops.